**Why checked-in files matter for Slack tasks**

Repository instructions or skills that exist only on a developer's laptop have no effect when that developer asks `@Claude` for help in Slack. Claude works from a newly made clone of the repository, so the `CLAUDE.md` files and skills it follows are the ones checked in there. Anyone who has used Claude Code on the web already knows this model, because Claude Tag handles its sessions the same way.